Anthropic's memory tool for the Claude API comes with no hosted storage. The tool runs client-side, meaning that a Claude 4 or later model does nothing more than request file operations such as creating, reading, updating or deleting a memory file. Carrying out each request is the job of the developer's application, on infrastructure that the developer controls. That infrastructure settles both the location of the memory data and the form in which it is kept. Memory lives entirely in the application.